Growth potential, margin profile and defensibility are named as the three things every buyer cares about, and so they are what the investment highlights of a sell-side memorandum should speak to. Since the document shapes what buyers expect on valuation, its story also has to back up the asking price. This guidance for writing a Confidential Information Memorandum comes from cim-builder, a skill in the Investment Banking plugin of the anthropics/financial-services repository.